**Matching an MCP server's location to a self-hosted session's setup**

Where the MCP server lives shapes what a self-hosted Claude Managed Agents (beta) session needs. A public MCP server can be used by the session as it is. For a server inside your network, there are two routes. Your worker, the process that runs tool calls on your infrastructure, can serve it wrapped as custom tools, which avoids tunneling. Otherwise, when execution and tool access should both stay inside your boundary, pair the self-hosted sandbox with an MCP tunnel.